A QA engineer, Lucia, files a puzzling bug against her company's sales dashboard in Claude. In a very long conversation, the first dashboard went grey once a second one appeared, as designed. Later she scrolled all the way back up, and the first dashboard was clickable again.

What she saw is a known limit of MCP App instance supersession, the pattern in which widget copies compare server-minted keys over a `BroadcastChannel` and older copies disable themselves. The election covers only the copies that are currently loaded. Claude can unload a copy that is far out of view, so an older copy can become active again when the user scrolls back to it.

Her team should therefore not treat being superseded as permanent. The pattern picks the newest among the loaded widgets, which may not be the newest in the whole conversation.